Predictions are useful to a furniture brand's paid-media buyer only once they reach her ad platform and the team's email tool. She has them in Faraday, a customer context platform, and wants them sent onward for each person.

Through the Faraday connector, Claude can deliver per-person fields and predictions by assembling two objects. A Scope combines a population with a payload: who is included and what is sent about them. A Target sends to a destination. The destinations that the connector's listing names are ad platforms, ESPs (email service providers), CRMs/CDPs, data warehouses, files and webhooks.

She can ask Claude to build a Scope from her audience and the predictions she wants, then to add Targets for the ad platform and the ESP. The connector's tools include `create_scope` and `create_target`.